The Compliance API's catch-up loop drives iteration off two Activity Feed response fields, `has_more` and `first_id`. It loads the stored cursor, fetches a page, stores the page's `data`, and advances the cursor only when `first_id` is not null. Once `has_more` is false it exits and writes the cursor to storage:

```text
cursor = stored_cursor
loop:
  page = GET /v1/compliance/activities?before_id={cursor}&limit=5000
  store(page.data)
  if page.first_id is not null:
    cursor = page.first_id
  if not page.has_more: break
persist(cursor)
```

Rotating the API key does not invalidate the stored cursor.